**Q: I grouped our Claude Enterprise cost report by model and some rows still show null. I thought grouping always filled the field in?**

Grouping is necessary but not always sufficient. In `GET /v1/organizations/analytics/cost_report`, `context_window` (`0-200k` or `200k-1M`), `inference_geo` (`global` or `us`), `speed` (`fast` or `standard`) and `model` (a name like `claude-opus-5-5`, in the form `models[]` accepts) are null unless that dimension is in `group_by[]`.

On grouped rows, `model` can be null for cost not tied to a model, such as code execution or some flat fees. `context_window` can be null where no tier exists, such as code execution. `inference_geo` can be null where the region is unset, the rows `inference_geos[]=not_available` matches.

This legacy Claude Enterprise endpoint needs `read:analytics`; new integrations use `GET /v1/organizations/analytics/cost`.